**Q: Honestly, bids aren't my headache. It's that our ads go stale and we keep showing them to the same people. Does the Adspirer plugin do anything about audiences or creative?**

According to its listing on the Claude marketplace, it covers both. For audiences, the Adspirer agent builds lookalike audiences (people who resemble an existing group, such as customers) and custom audiences. For the ads themselves, it refreshes ad copy and creative. The listing also says Adspirer "catches creative fatigue early," creative fatigue being the decline in results that comes when people have seen the same ad too often. These sit alongside its keyword, bid and budget work as part of campaign optimization.